**Finding the plan that a stronger model gave your executor**

To read the strategic guidance that a higher-intelligence model gave an executor model during a Messages API call, look in the API response, since that is where the output is delivered. Once the response is complete, no copy is stored on the server side. This is the data handling of Claude Platform's advisor tool (beta), which qualifies for zero data retention. The eligibility is restricted for Covered Models, a group that includes Claude Opus 5.6 and that needs 30-day retention unless your organization qualifies for zero data retention with those models.